**Q: How does CiteLLM handle numbers that are computed rather than quoted?**

Calculated figures show their formula, with each input highlighted. That is how CiteLLM, a PDF verification connector in the Claude marketplace, describes its treatment of derived numbers. Suppose you ask Claude for a figure that has to be worked out from several values in a 10-K. According to CiteLLM's listing, the result is displayed along with the formula used to reach it, and every input to that formula is highlighted. You can then check two things separately: whether the formula is the one you wanted, and whether each input is the right value.